Imagine an order-tracking function that takes one mandatory string, the order number. Exposing it through the Claude Messages API means writing down an identifier, a sentence of explanation and the shape of that argument. Those three pieces become `name`, `description` and `input_schema` in an entry of the request's `tools` array, and the schema itself is an object built from `type`, `properties` and `required`.

```json
{
  "name": "get_order_status",
  "description": "Get the shipping status of an order",
  "input_schema": {
    "type": "object",
    "properties": {
      "order_number": {"type": "string", "description": "Order number"}
    },
    "required": ["order_number"]
  }
}
```